Five strings describe the Claude Code team memory mode in Claude Compliance API records: `"off"`, `"github_repo"`, `"specific_groups"`, `"all_org_members"` and `"unspecified"`. A change lists the mode immediately before it as `previous_value` and the mode immediately after it as `current_value`, and either field may be null instead. The feed at `GET /v1/compliance/activities` reports the change in a `ClaudeOrganizationSettingsUpdated` activity, where the matching `updates` entry has the type `claude_code_team_memory_mode`.